**A store has sprawled past its purpose: what next?**

Consider a memory store that began with conventions for one project and now covers far more than it usefully should. In Claude Managed Agents (memory stores are in beta), the agent can keep consulting that material while everything new is recorded somewhere else. Give the session a new store for writing, and attach the oversized one alongside it with its access set to `read_only`.